Kwame built a monitor for a tutoring service's agent sessions. It has two flaws: it keeps waiting for activity from sessions that staff have removed, and its running total of spend is inflated because it adds up every consumption report it receives.

Two events in Claude Managed Agents on Amazon Bedrock (beta API) fix this. `session.deleted` is emitted when a session has been deleted. It terminates any active event stream, and no further events are emitted for that session, so the monitor can stop listening. Its `processed_at` gives the time of deletion.

`session.usage` is a periodic snapshot of the session's cumulative usage and tracked list cost. Because each snapshot is cumulative, Kwame should display the latest one instead of summing them. List Events puts it first with this request:

```
GET /anthropic/v1/sessions/{session_id}/events?types[]=session.usage&order=desc&limit=1
```